**Questions and Answers on Fitting Claude to Established Industries: IFS Nexus Black**

IFS Nexus Black builds Resolve, an AI assistant for industrial engineers that runs on Claude. These answers draw on Anthropic's customer story about the company.

**How does Claude reach data held in older systems?**
The story points to the Model Context Protocol (MCP), which Anthropic built and open-sourced. MCP facilitates easier connections between systems, among them legacy infrastructure that has traditionally been challenging to integrate. With it, Claude can bridge the data silos that have long complicated industrial operations.

**What keeps engineers from being buried in documents?**
IFS relies on Claude's Skills to manage the complex context that accumulates over decades of industrial data. The purpose is to give engineers information that is relevant and accurate without leaving them drowning in documentation.

**Did a customer find the result suited to its industry?**
Badri Narasimhan did. As Chief Technology & Business Growth Officer for William Grant & Sons, which uses Resolve at a distillery, he said IFS Nexus Black "understood our industry—they weren't trying to apply something generic." In his words, the work has been innovation that is "practical, fast, and connected to results, not theory."

**What does IFS Nexus Black say about safety?**
Its CEO, Kriti Sharma, described the company as working "in environments where safety and compliance aren't optional." Sharma also said: "If you don't build AI safety-first in our world, lives are put at risk."

**Why does Anthropic see a fit?**
The story states that Anthropic's commitment to safe and reliable AI aligns with the operational requirements of industries in which system failures have severe consequences.